**Q: I've been telling users to open a terminal and log in to AWS whenever their Bedrock session lapses, since Claude Desktop can't do that itself. Correct?**

That step isn't required. With a named AWS profile, Claude Desktop on 3P (third-party inference) notices when the cached IAM Identity Center token is missing or expired. It prompts the user to sign in and runs the login command itself, for example:

```
aws sso login --profile claude-desktop
```

The command opens the browser for IAM Identity Center sign-in and caches a token under `~/.aws/sso/cache/`. Whenever the token can be refreshed silently, the app refreshes it with no prompt. Running the command in a terminal still works, because the app and the AWS CLI share the same token cache.